An IT lead at an engineering firm is rolling out a third-party (3P) deployment of Claude Desktop. Staff keep asking whether their earlier conversations and terminal coding sessions can come along, and one engineer has started pasting old chats into text files.

History import, added for 3P deployments in Claude Desktop v1.28929.0 (2026-08-11), covers this need. The IT lead sets `claudeAiImport.enabled` to `true`, and users then import from Settings > Import. Three kinds of history can be brought into the app:

- a Claude.ai data export;
- Cowork, Code, and Chat sessions, taken from other Claude installs on the same computer or from an app data folder that the user picks;
- terminal Claude Code sessions.

The import depends on `claudeAiImport.enabled` being `true`, so turning that setting on is the administrator's first step.